**Q: Multi-cloud shop here. For user profiles, is "linking" the same step everywhere, or does each platform want something different connected?**

It varies. Linking connects a cloud resource to the Anthropic organization that creates your user profiles, and the first thing to link depends on the platform:

- **Claude Models on Google Cloud (Google managed):** each Google Cloud project that sends user profile IDs.
- **Microsoft Foundry, for deployments hosted on Anthropic:** the organization that holds your Foundry resource.
- **Claude Platform on AWS:** nothing, provided your organization on that platform creates the profiles.
- **Claude Models on Google Cloud (Anthropic managed):** nothing, on the same condition.

The two "nothing" cases hold only when the profiles come from that platform's own organization. Choose the organization carefully wherever you do link, because you can't unlink an account or project yourself.